A freelance developer is wrapping up a Claude-powered wedding-speech drafting tool and handing the repository to her client. She wants the client's next engineer to produce the results page from the repo alone, without fetching anything else first.

By default, the report builder for an eval made with `/claude-api build-eval` stays with the claude-api skill, not in the project. To make the committed eval fully self-contained, she copies `shared/evals/report/build-report-lite.mjs` into the committed eval directory. The file is 15 KB and has no dependencies, so it adds almost nothing to the repo, and it builds `report.html` when run with `node` on `.claude/hillclimb/<flow>/`. The full report viewer, made of `build-report.mjs` and `lib/` at about 1 MB, can be copied too, but only when those files are on disk.